**Comparing the Honeybadger plugin's create, delete and get tools**

The tools listed for Honeybadger's official MCP server in the Claude marketplace are named with a verb followed by an object. Three verbs appear in the list: create, delete and get. The table arranges the listed names by object.

| Object | Create | Delete | Get |
|---|---|---|---|
| Alarm | `create_alarm` | `delete_alarm` | `get_alarm`, `get_alarm_history` |
| Check-in | `create_check_in` | `delete_check_in` | `get_check_in` |
| Dashboard | `create_dashboard` | `delete_dashboard` | `get_dashboard` |
| Fault comment | `create_fault_comment` | `delete_fault_comment` | `get_fault_comment` |
| Ingestion key | `create_ingestion_key` | `delete_ingestion_key` | |
| Integration | `create_integration` | `delete_integration` | |
| Project | `create_project` | `delete_project` | |
| Site | `create_site` | `delete_site` | |
| Deploy | | | `get_deploy` |
| Fault | | | `get_fault`, `get_fault_counts` |

Creation and deletion are fully paired. Each of the eight creation tools has a delete tool for the same object, so the two columns cover identical rows.

Retrieval follows a different pattern. Alarms, check-ins, dashboards and fault comments appear under all three verbs, and alarms have a second retrieval tool, `get_alarm_history`. Deploys and faults show up in this table only in the get column, where faults have both `get_fault` and `get_fault_counts`.

The contrast between tools that retrieve and tools that create or delete is worth reading alongside the plugin's permission choice. Honeybadger's listing says that users can grant the server either read-only or read/write access to their Honeybadger account.